`anthropic` is the gem name of the Anthropic Ruby SDK, which applications use to call the Claude API. Bundler adds it to the application's `Gemfile` with one command:

```bash
bundle add anthropic
```

The gem runs on Ruby 3.2.0 or higher. Along with the API client, it includes comprehensive types and docstrings in three formats: YARD, RBS, and RBI. Sorbet types are part of what it provides.